The clinical-trial-protocol skill, from Anthropic's anthropics/healthcare GitHub repository, gives two typical figures for an NDA (new drug application) covering a new chemical entity. On pivotal trials, it says the number required is "typically 2 adequate & well-controlled Phase 3 trials". On the safety database, it says the size is "typically 1500+ patients for chronic use". Both numbers are offered as typical values, and Claude is told to extract the actual requirements from precedents in Drugs@FDA and ClinicalTrials.gov.